**Midway through exporting a memory store, can I flip on the new beta header and carry on from page 40?**

*I also sort with `order`, if that matters.*

No, begin again at page one. The `agent-memory-2026-07-22` beta header, added on July 2, 2026 for Claude Managed Agents memory stores, changed this endpoint:

```
GET /v1/memory_stores/{memory_store_id}/memories
anthropic-beta: agent-memory-2026-07-22
```

Page cursors (the tokens that mark your position in a list) issued without the header aren't valid with it, so the cursor you hold for page 40 can't be reused. Your sorting matters too: with the header, `order_by` and `order` were ignored, and results came back in a stable order that the server defines. If the export needs a particular order, sort the memories in your own code.